**Claude Code printed "Not using the self-hosted runner's model access". Is there a setting for that, or a flag?**

*I've been administering our runners for a while, but this line is new to me. I'd like the exact names so I can search for them.*

Both a setting and a flag relate to it:

- the `allowNestedModelAccessUnderForceLogin` setting
- the `--nested-model-access` flag

Whenever Claude Code shows `Not using the self-hosted runner's model access`, those are the two names to look up in the Claude Code documentation. Note the difference in form when searching: `allowNestedModelAccessUnderForceLogin` is a camel-case setting name, while `--nested-model-access` is a flag with hyphens.